**Schema notes: storing Purview label results from the Compliance API in SQL**

Microsoft Purview sensitivity labels (MIP labels) classify files, for example as Confidential. For Claude Enterprise organizations, the Compliance API reports the labels that a file had at upload in a `purview_sensitivity_labels` field (beta; some organizations don't get it). Two tables hold the result without losing meaning:

```sql
CREATE TABLE label_read (
  file_id   TEXT PRIMARY KEY,
  read_type TEXT              -- NULL when the field is absent or null
);

CREATE TABLE label (
  file_id         TEXT NOT NULL,
  label_id        TEXT NOT NULL,
  label_name      TEXT,
  entra_tenant_id TEXT,
  set_at          TEXT,
  has_protection  BOOLEAN
);
```

`read_type` stores the field's `type`, which says whether Anthropic read the labels: `found`, `unreadable`, `not_applicable`, or `not_checked`. The loader writes any unrecognized value as `not_checked`.

A NULL `read_type` means that Anthropic recorded no answer, not that the file is unlabeled. The organization may not get labels, the upload may predate labels being on, or the file may have been added in a way that records none.

`label` is a separate table because a `found` result lists up to 16 labels. That list can be empty or incomplete. Its values come from the file, so anyone who could edit the file could have changed or removed them before upload.

Among the label fields, only `label_id`, the label's GUID, is always present, so the other four label columns are nullable. `label_name` is the name stored in the file. Rows loaded from the Activity Feed never have it, while file metadata and chat messages can supply it. Files uploaded before December 9, 2026, lack it, as do some newer files. Reports should join `label_id` to a label list taken from Microsoft Purview, since `label_name` can differ from the display name there.